**Three commands in three chat messages**

At an aquarium, the handover notes for the Claude Enterprise MCP tunnel are scattered across a chat thread: one message upgrades the release, another watches it, and a third lists the pods. A new developer wants one block to paste after editing `values.yaml`.

For a Helm install, the three steps join with `&&`:

```bash
helm upgrade mcp-tunnel \
  oci://us-docker.pkg.dev/anthropic-public-registry/charts/tunnel:<chart-version>@<chart-digest> \
  -n mcp-tunnel \
  -f values.yaml &&
  kubectl -n mcp-tunnel rollout status deployment/mcp-tunnel &&
  kubectl -n mcp-tunnel get pods -l app.kubernetes.io/component=gateway
```

The placeholders take the recorded chart version and digest. Pass the whole file rather than `--reuse-values`, which can keep a deleted route, and swap `mcp-tunnel` for your own install name if it differs. In the final pod list, look for no old pods and every new pod Ready, which means connected to Anthropic.